Running an online ceramics shop on Wix, the owner's technical partner is curious whether Claude can only write app code or can also work with the shop's site, store and content directly.

The Wix plugin for Claude has a built-in MCP server for this. An MCP server is a component that connects Claude to an outside service, and this one connects to Wix's platform. The plugin's listing names three kinds of work it supports: direct site management, eCommerce operations and CMS (content management system) operations.

Because the server is built in, it comes as part of the plugin. It sits alongside the plugin's 16 development skills, so the partner gets help with building Wix CLI apps and a connection to the Wix platform from the same installation.